**Commands and scheduled agents**

The Commercial Counsel plugin in Anthropic's claude-for-legal repository separates two kinds of work. Interactive commands, such as `/commercial-legal:review [file]`, run when a user invokes them while working a matter. Scheduled agents run on their own cadence, "for what moves while you're not looking." There are three of these agents: renewal-watcher, deal-debrief and playbook-monitor.